Before creating the load balancer or Ingress that accepts HTTPS traffic for Claude apps gateway on Google Cloud, settle which address it will use. That address should be internal, since the private-network check on `/login` rejects a public forwarding-rule address such as the one an external GKE Ingress of class `gce` provisions. The step that supplies it is reserving an internal IP address, which you then use when you create the front end.